**Q: We put our self-serve Claude Enterprise plan on a credit card just to get going. Finance would now prefer a bank transfer. Are we stuck with the card?**

You aren't. Self-serve Claude Enterprise organizations can pay in three ways: credit card, debit card, or ACH bank transfer. The payment method can be switched at any time in Organization settings > Billing. Making the change requires being an Owner or a Primary Owner, or holding a custom role with the Billing permission set to "Can manage". Before moving to ACH, read the Claude Help Center article "What is the Enterprise plan?", which covers ACH activation timing and auto-reload.